An online shop has two agents. One answers quick product questions and consults a stronger model once or twice per conversation. The other reconciles supplier catalogs over a long loop with many consultations. The team turned on transcript reuse for both, and the quick agent became more expensive.

Both agents use the advisor tool (beta) on the Messages API, where the `caching` field on the tool definition caches the advisor model's transcript across calls in one conversation. Whether it pays off depends on the number of calls. With two or fewer advisor calls per conversation, the cache write costs more than the reads save. Caching breaks even at roughly three calls and improves from there.

The catalog agent should keep `"caching": {"type": "ephemeral", "ttl": "5m"}` on its `advisor_20260301` tool, since long agent loops benefit. The product question agent handles short tasks and should leave caching off.